A hobbyist runs his first interactive Claude Code slash command and expects a menu of choices, but no questions show up at all.

The troubleshooting guide in the command-development skill (plugin-dev plugin, anthropics/claude-plugins-official) gives three checks for questions not appearing. First, verify that AskUserQuestion, the tool that presents the questions, is listed in the command's `allowed-tools` frontmatter field:

```markdown
---
description: Interactive setup command
allowed-tools: AskUserQuestion, Write
---
```

Second, check that the question format is correct. In the skill's parameter example, each question has `question`, `header`, `multiSelect` and `options`, and each option has a `label` and a `description`. Third, ensure that the options array has 2-4 items. He goes through the three checks in turn against his command file.